# Worked example: a DoD tenant running the Claude Office add-in on Bedrock

An administrator in a US Gov DoD tenant wants the Claude Office add-in in Outlook, Word, Excel and PowerPoint, with Bedrock serving the model. The tool is `build-manifest.mjs` from the claude-for-msft-365-install plugin.

**Pick the cloud value.** The `graph_cloud` key is one enum value and never a URL; each value maps to a fixed pair of Graph and Entra endpoints. The choices are `global` (Commercial or GCC, the default, may be omitted), `us-gov-high`, `us-gov-dod` and `china` (21Vianet). GCC High and China are auto-detected and are set only to pin them. DoD is different: it shares an authority host with GCC High, auto-detect picks GCC High, and so `us-gov-dod` is always required.

**Build the Outlook manifest.**

```bash
node "${CLAUDE_PLUGIN_ROOT}/scripts/build-manifest.mjs" outlook manifest-outlook.xml \
  <provider keys> entra_sso=1 graph_client_id=<your-app-guid> graph_cloud=us-gov-dod
```

Dropping `graph_cloud` gives the GCC-High version of this command.

**Expect the checks.** The script applies the rules the add-in applies at load. A mistyped, unrecognized value is a hard error. Any non-global value requires `graph_client_id`; without one, sign-in fails with an opaque AADSTS700016.

**Repeat the key for the other apps.** Word, Excel and PowerPoint share the auth path, and `graph_cloud` governs their Entra SSO authority as well, so it goes into the `office` manifest too.

**Check the AWS side.** For Bedrock or workload identity federation (WIF), a `.us`-issued idToken has the issuer `https://login.microsoftonline.us/{tenant}/v2.0`. The AWS OIDC identity provider must be configured with that issuer and not the `.com` one.